Helping a single worker through a single hard moment is one aim, and helping the entire domestic workforce build more power is the other. Alistair Stephenson of the National Domestic Workers Alliance paired them as the individual and the collective when Anthropic asked what was next for the organization's AI tool. Both, he said, define the future of Ask Aya, the support system for nannies, cleaners, and home care workers that is built on Claude.